**I'm new to on-call. In the "Ship Your First Managed Agent" workshop, three pages fire within half an hour. Does each one get its own write-up?**

That depends on their causes. The team conventions in `memory-seed/postmortem-conventions.md`, from the anthropics/cwc-workshops repository, set one incident per root cause. When two pages (the alerts that reach the on-call engineer) share a root cause, they are written up together as a single incident, and the second page is listed as a symptom. The workshop's fictional scenario opens with slow inventory, slower checkout and a cart throwing errors, with no idea yet whether that is one problem or three. Under this convention, the number of incidents follows the number of root causes, not the number of pages.